"We never let Claude run code, so why is there a sandbox ID in this response?" The question comes from a developer debugging a camera-gear buying guide whose hand-written loop only lets Claude look things up online.

A `container` in a Claude API response identifies a sandbox used for code execution, and declaring the code execution tool is not the only way to get one. The dynamic filtering of the web tools also runs through code execution, so it produces a `container` too.

The buying guide's manual loop should therefore treat it like any other container. Once a response has one, save `container.id` and pass the last ID received as `container` on all later requests, holding on to it when a later response has none. Without the ID, a turn resumed after `stop_reason: "pause_turn"` runs in a new container, and files written before the pause are gone.